The `configs` array of `agent_toolset_20260401` is where web access gets decided in Claude Managed Agents. List both `web_fetch` and `web_search` there explicitly, and give `enabled: true` only to those the job needs. Sites known in advance go in `allowed_domains`. When the environment uses `limited` networking, those sites also go in the environment's `allowed_hosts`. For a job that needs to find pages only:

```json
{
  "type": "agent_toolset_20260401",
  "configs": [
    { "name": "web_fetch", "enabled": false },
    { "name": "web_search", "enabled": true }
  ]
}
```